Removing an MCP server in the Enterprise Admin Console withholds it from everyone in the organization. The removal applies to two products at once: the Claude for Microsoft 365 add-in (Claude for Excel, PowerPoint, Word, and Outlook) and Claude Desktop. An MCP server is a connector that supplies tools to Claude, and the servers an organization manages are listed under "Managed MCP servers" on the Connectors page under Desktop 3P. Console settings reach only the add-in members who sign in to this organization.